**Q: Is there any official way for a script to authenticate to an MCP server on its own, with nobody clicking "approve"?**

Yes. The Model Context Protocol (MCP) has an extension called OAuth Client Credentials, whose identifier is `io.modelcontextprotocol/oauth-client-credentials`. It brings the OAuth 2.0 client credentials flow, defined in section 4.4 of RFC 6749, into MCP. Its purpose is machine-to-machine authentication: an automated system can connect to an MCP server without interactive user authorization. Your script acts as the MCP client and authenticates as an application instead of on behalf of a person. If a human user should explicitly authorize the access, choose the standard MCP authorization flow rather than this extension.